**The thumbs up/down feedback button and model training**

The thumbs up/down feedback button is one way for a user of an Anthropic commercial product, such as Claude for Work, to report feedback explicitly. Using it has a consequence for training: Anthropic may then use that user's chats and coding sessions to train its models. The same permission arises when the user explicitly reports a bug or otherwise chooses to allow Anthropic to use their data. Without such a step, the default for commercial products applies, and inputs and outputs are not used for training.